**I opened the Claude Console and the long list on the left is gone. What happened to it?**

Anthropic replaced it. A changelog entry titled "Claude Console gets new navigation," listed for API accounts, announced that Console pages are now grouped into sidebar sections instead of appearing in one long scrolling list. Messages and Agents are two examples of those sections. To find a page now, start from the section it belongs to. The announcement's screenshot, for instance, shows the Messages panel open with Playground selected inside it. The same redesign placed search, docs and the credit balance in a new top bar.